An urgent and large shortage gets a combined response in Anthropic's StockPilot inventory workshop: move a bridge quantity from another warehouse right away, then cover the rest with a purchase order. A plain supplier reorder is preferred over a transfer if the quantity is large, if no warehouse has surplus stock, or if the supplier's lead time is comparable to that of a transfer. Whatever the choice, the instruction to Claude is "State which path you chose and why." All of this is written in the reorder-policy skill.